**Q: I have the signing key for agent identity on my self-hosted Claude Managed Agents server. How do MCP servers get the public half to verify tokens?**

Export the public keys with the server binary and host the output at your issuer URL, the address from which receivers fetch keys:

```bash
CMA_AGENT_IDENTITY__ISSUER=https://agents.example.com \
CMA_AGENT_IDENTITY__KEY_FILE=./agent-identity/signing-key.pem \
  ./cma-server export-issuer -out issuer-files
```

Replace `https://agents.example.com` with your own issuer URL. The command writes the public keys to `issuer-files/.well-known/`. Serve the `issuer-files` directory at the root of the issuer's hostname, and set the content type to `application/json`. A static web host can do this job, while the Managed Agents server itself doesn't serve the keys at the paths that receivers fetch. Avoid repeating key creation and this export casually, because that can overwrite the key and publish another.